When a Zoom App obtains OAuth tokens, localStorage, sessionStorage and cookies are all the wrong places to keep them, because each is frontend storage. The tokens should be held server-side, for example in Redis or an encrypted database. This rule appears in bold under the Token Storage heading of the Zoom Apps security guide, part of the partner-built Zoom plugin in the anthropics/knowledge-work-plugins repository.